A beekeeping cooperative's developer has a honey-labelling agent whose capture library hands back raw bitmap bytes. She needs to know what form to return them in, and the larger ones already feel slow.

Claude's computer use tool takes screenshots encoded as base64 PNG or JPEG. With `computer_toolset_20260801`, the image goes inside a `tool_result` block that carries the toolset name, as in this Python example, where `block` is Claude's `tool_use` block and `png_base64` is the encoded capture:

```python
result = {
    "type": "tool_result",
    "tool_use_id": block.id,
    "toolset_name": "computer",
    "content": [{
        "type": "image",
        "source": {
            "type": "base64",
            "media_type": "image/png",
            "data": png_base64,
        },
    }],
}
```

For the slowness, compressing large screenshots is worth considering, as it can improve performance. It is also recommended to include relevant metadata, for example a timestamp or the state of the display.